**`before_id` or `after_id`: which one moves toward newer activities?**

*I saved `last_id` from yesterday's Claude Compliance API run and sent it as `after_id`, expecting today's events. Did I pick the wrong direction?*

Yes. That pairing is for a backfill, which walks the opposite way. For newer activities, call `GET https://api.anthropic.com/v1/compliance/activities` repeatedly until `has_more` is `false`, save `first_id` from that final response, and send it as `before_id` on the next run. The Activity Feed then returns activities newer than your saved cursor.

The two pairings are:

- Incremental reads: persist `first_id`, pass it as `before_id`.
- Backfill: persist `last_id`, pass it as `after_id`.

A cursor is an opaque string that marks your position in the feed, so pass it unchanged and never parse it.